**Design note: prompt instruction, slash command or hook?**

An agent built with the Claude Agent SDK for Python can be steered in several ways, and the Claude Cookbook chief of staff agent, configured for `claude-opus-5-5`, uses three of them for different jobs.

*Prompt instructions shape a single response.* When the agent runs with `permission_mode="plan"`, the application wants the plan as text that it can parse. The prompt therefore asks for XML tags around the plan, for clean extraction from long output. It also asks for the plan in the response itself, so that it arrives in the message stream, and it rules out the Write tool, so that the plan takes no detour through files.

*Slash commands standardize what users ask.* A custom slash command such as `/budget-impact` is shorthand that expands into a predefined prompt template. It suits questions that come back often, since people reuse a vetted prompt instead of typing a complex one again, which makes requests consistent. It grants the agent no new capability.

*Hooks handle what must happen automatically.* A hook is a script, written in Python in this project, that runs on events such as before or after a specific tool call. Deterministic execution makes hooks the fit for guardrails, validation and audit trails around an agent that otherwise works freely. This settings entry runs a script after each completed Write call:

```json
"hooks": {"PostToolUse": [{"matcher": "Write", "hooks": [{"type": "command", "command": "$CLAUDE_PROJECT_DIR/.claude/hooks/report-tracker.py"}]}]}
```

A second entry with `"matcher": "Edit"` extends the audit and compliance log to edits of financial reports.